**Using `cp` to renew an MCP tunnel certificate on Docker Compose**

`cp` is the command for writing your renewed server certificate to a Docker Compose install of a Claude Enterprise MCP tunnel. From the deployment directory, copy the new files over the old ones, replacing `/path/to` with the directory that holds them.

```bash
sudo cp /path/to/tls.key data/tls.key && sudo cp /path/to/tls.crt data/tls.crt
```

The proxy doesn't see a file that `mv` or `install` replaced. If you used either, create both containers again, and they start with the new files.